`max_tokens` appears twice in Claude structured outputs troubleshooting: as a request parameter and as a stop reason. A response marked `stop_reason: "max_tokens"` was cut off, possibly before it reached the limit. Its output might be short, empty or incomplete, and it might not match the schema. To recover, raise the parameter and retry. The Java and PHP SDKs spell it `maxTokens`, and the C# and Go SDKs spell it `MaxTokens`.